Checking serious adverse event (SAE) narratives against a protocol to flag those meeting expedited reporting criteria is work at the level of a study or submission. So is going through all the site monitoring reports in a study folder, reconciling a section of a trial master file (TMF), or turning a folder of tables, listings and figures (TLFs) into a draft clinical study report (CSR) section. For work of this kind, which spans folders and apps, Anthropic's Claude Science product guide says to reach for Claude Cowork, its desktop application.